# On-call runbook: a Ruby worker stops getting replies from Claude

Applies to workers that call the Claude API through the Anthropic Ruby SDK.

**First, read the exception class.** Whether the SDK could not connect or the API answered with a 4xx or 5xx status, the raised error descends from `Anthropic::Errors::APIError`. The subclass decides which branch to follow.

**Branch 1: connection failure or timeout.** These appear as `Anthropic::Errors::APIConnectionError` or its subclass `APITimeoutError`. Inspect `cause`, where the original lower-level exception is kept:

```ruby
begin
  anthropic.messages.create(
    max_tokens: 1024,
    messages: [{role: "user", content: "Hello, Claude"}],
    model: Anthropic::Model::CLAUDE_OPUS_5_6
  )
rescue Anthropic::Errors::APIConnectionError => e
  warn "underlying failure: #{e.cause.inspect}"
end
```

**Branch 2: authentication error on a worker signed in with `ant auth login`.** That sign-in stores an access token, and the Ruby SDK never renews it, so expiry produces authentication errors. Proceed in this order:

1. Run `ant auth print-credentials --access-token > /dev/null`. A token that has expired, or will expire within 2 minutes, is renewed and saved.
2. Keep the `> /dev/null` redirect, which prevents the token from reaching the terminal and the logs.
3. Leave the worker running. Its next request uses the new token.
4. If the command warns that it couldn't renew the token, repeat `ant auth login`.

**Branch 3: the worker's credentials recently changed.** Check the key type. An organization-scoped personal or service account key requires the workspace ID in the `anthropic-workspace-id` request header. Confirm also which method the worker actually uses, since other options exist, including Workload Identity Federation.